**Q: I'm comparing Claude models on Sierra's tau2-bench and was about to build a price table so I can multiply token counts by per-token rates. That's the only way to get dollar cost per task, isn't it?**

No, you can skip the price table. Every simulation in a tau2-bench `results.json` carries an `agent_cost` field, and the eval-audit-and-sweep skill in Anthropic's "Picking the Right Model" workshop describes it as a pre-computed dollar figure, with no need to re-price the tokens. Read it straight from the entries of the `simulations` list:

```python
import json
d = json.load(open(p))  # p is the path to a results.json
print('cost:', d['simulations'][0]['agent_cost'])
```